Working backward from printed output shows how a basic Claude API call in Java fits together. The text comes from blocks in `message.content()`. That `Message` is what `client.messages().create(params)` returns. The `params` argument is a `MessageCreateParams` object built beforehand, and `client` came from `AnthropicOkHttpClient.fromEnv()`. Read forward, these four pieces are the Anthropic Java SDK quick start. On a JDK before 25, the last line prints with `System.out.println`.

```java
AnthropicClient client = AnthropicOkHttpClient.fromEnv();
MessageCreateParams params = MessageCreateParams.builder()
    .maxTokens(1024L)
    .addUserMessage("Suggest a name for a sailboat")
    .model(Model.CLAUDE_OPUS_5_6)
    .build();
Message message = client.messages().create(params);
message.content().forEach(contentBlock ->
    contentBlock.text().ifPresent(textBlock -> IO.println(textBlock.text())));
```